Attio's listing in the Claude marketplace names 23 tools for its integration with Claude. Three of them concern the workspace and identity: `list-workspace-members`, `list-workspace-teams` and `whoami`. The other 20 deal with records and attributes, notes, tasks, emails, calls and meetings in the Attio CRM (customer relationship management system).